If `/ship` in Claude Code reviews your change but commits nothing, and no message beginning `/ship didn't commit or push` explains why, look at how the remote is addressed. For gitlab.com, bitbucket.org, or Azure DevOps, the remote should be changed to its `https` address before you push the branch by hand, with a `.git` ending on GitLab, whenever the current address relies on an SSH host alias.